**`System.out.println()` and `System.out.print()` in Java STDIO MCP servers**

`System.out.println()` and `System.out.print()` both write to standard output (stdout), and a Java Model Context Protocol (MCP) server that uses the STDIO transport must never call either of them. Anything sent to stdout corrupts the server's JSON-RPC messages and breaks the server. Even a single debugging line is forbidden in a STDIO-based server:

```java
// Never do this in a STDIO-based MCP server
System.out.println("Processing request");
```

The prohibition is specific to STDIO; HTTP-based MCP servers may log to standard output.